**Token handling in keyless Foundry sign-in for Claude for Microsoft 365**

Keyless Foundry sign-in has the Claude Office add-in obtain the user's Microsoft Entra ID token through Nested App Authentication inside Office. The add-in sends the token to `<resource>.services.ai.azure.com` as `Authorization: Bearer`. It renews the token silently before expiry, and if Azure rejects a token early, it re-authenticates once. A user sees a Microsoft sign-in prompt when silent sign-in is not available. On a first sign-in, the add-in then connects automatically.